**The thinking block `signature` in the Claude API**

`signature` is a cryptographic value attached to each `thinking` block that Claude returns when extended thinking is on. It covers the full, unsummarized reasoning, not just a summary you may see displayed. When you continue the conversation, for example to send tool results, the block has to go back unchanged with its signature intact. The Claude API verifies it and answers with a 400 error if verification fails. This Python SDK snippet corrupts a signature, so a request replaying `tampered_turn` is rejected:

```python
tampered_turn = []
for block in response.content:
    block_dict = block.model_dump()
    if block_dict["type"] == "thinking":
        block_dict["signature"] = block_dict["signature"][:-4] + "AAAA"
    tampered_turn.append(block_dict)
```